A hearing-aid retailer that holds a Business Associate Agreement (BAA) with Anthropic wants extra safeguards on an internal Claude tool for store-lease analysis. The developer's first question is whether the current organization can host it.

For Enterprise Frontier Safeguards (EFS), in beta on Claude Platform, the answer for a company that has or needs a BAA depends on Legacy Zero Data Retention (ZDR):

- **With Legacy ZDR**, EFS runs in a new organization, whether or not the BAA coverage relies on Legacy ZDR. The company contacts its Anthropic account team about that organization before accepting the terms.
- **Without Legacy ZDR**, EFS runs in an organization that has no protected health information (PHI) in any workspace.

The retailer turns out to have Legacy ZDR, so the developer emails the account team and asks the Organization Admin to wait before accepting.